Re-drawing the split is the remedy when an eval's train and test means fail to agree within noise at baseline. Make that comparison before round 1 of a hillclimb (repeated rounds of improving a Claude API prompt or configuration), and re-draw before that round begins if the means diverge. A random draw costs nothing in diagnostic focus: the analyzer, which examines train results to propose fixes, remains free to concentrate on failures inside the train set.